**Tracking whether Claude can reach members' own computers**

From scheduled tasks, Claude on the web, or Claude for iOS and Android, members can let Claude reach the files, apps, and browser on their own computer, provided their role allows it and the organization's "Computer access" setting permits it. When this setting changes, Anthropic's Compliance API feed (`GET /v1/compliance/activities`) reports boolean before and after values. Null points to the organization's default: in `previous_value` it shows that no value was saved earlier, and in `current_value` it shows that the saved value was cleared. The entry appears in a `ClaudeOrganizationSettingsUpdated` activity with the type `computer_access_enabled`.